After a semester project that connected an AI assistant to a library catalog, a computer science student wants to give something back to the Model Context Protocol (MCP). He has been scrolling through the GitHub issue list at random and can't tell which tasks suit a beginner.

The MCP Contributor Ladder, set out in SEP-2148 (a Final process proposal created 2026-01-15), recommends four ways to begin. He can review the Contributing Guide at modelcontextprotocol.io/community/contributing. He can join the community channels, which are Discord and GitHub Discussions. He can attend working group meetings. And for his immediate problem, he can look for issues that carry either of these tags:

```
good-first-issue
help-wanted
```

Nothing has to be approved first. The entry role, Contributor, has no formal requirements and covers anyone who has contributed to MCP in any form.